SEP-414, a Model Context Protocol (MCP) proposal created on 2025-04-25 and now Final, documents the conventions for propagating OpenTelemetry (OTel) trace context in MCP. It identifies the `_meta` field as the carrier for W3C Trace Context keys. This choice comes from the OTel semantic conventions for MCP, which already specified `_meta` for that purpose, and the proposal noted that the C# SDK and other implementations were following the practice. As a Final proposal, SEP-414 is a historical record, and the current MCP specification holds the authoritative requirements.